A podcast producer records guest interviews over video calls and wants transcripts and playback for the sessions she ran last week. Searching by subject would not help her, since she knows the dates and wants the recorded material itself.

The Zoom plugin's zoom-mcp skill assigns this need to the recording-oriented retrieval path of the Zoom MCP server. That path is for users who need transcript-capable resources, recording playback resources, or a recording lookup by user or date range.

It requires two scopes, which are the named permissions the tools depend on. `cloud_recording:read:list_user_recordings` lets `recordings_list` list her recordings, and `cloud_recording:read:content` lets `get_recording_resource` fetch the resources for one of them. She grants both, lists recordings for her date range, and then retrieves the resources for each interview she needs.